**The two prerequisites of a `wag` credential: declaration and allowance**

Workload authorization grants, in beta for self-hosted Claude Managed Agents, need two things in place before the vault credential is created. The first is the MCP server declaration, which belongs on the agent and not on the session. It carries the server's exact URL and its toolset, and it has no `auth` field. The second is at the authorization server that protects the MCP server, which must allow the agent's ID for this MCP server and scope, along with the ID of each subagent that calls the same server.